**Why does merely looking at our key produce CloudTrail denials?**

*Nobody changed anything today. An admin only opened the key on claude.ai to view it, and four access-denied events landed in AWS CloudTrail. Is our key policy broken?*

Four access-denied errors per check are expected. On Claude Platform and Claude Enterprise, Anthropic checks a customer-managed encryption key (CMEK) on three occasions: when you verify it, when you attach it to a workspace, and when you view it on claude.ai. Viewing counts, so your admin's visit triggered a check.

Every check adds its own four errors to CloudTrail. Verifying a key and then attaching it to a workspace means two checks, and therefore eight expected entries.